A game developer set up WSL, the Linux environment on her Windows laptop, long ago and never changed its version. She installs Claude Code inside it, types `claude`, and sees:

```text
cannot execute binary file: Exec format error
```

This message in WSL means the distribution is running on WSL1 and has hit a known regression in the Claude Code native binary, tracked as issue #38788 in the anthropics/claude-code GitHub repository. The binary's program headers changed in a way that WSL1's loader can't handle.

The cleanest fix is to convert the distribution to WSL2. She runs this from PowerShell, putting her distribution's name in place of `<DistroName>`:

```powershell
wsl --set-version <DistroName> 2
```

Anyone who has to remain on WSL1 has an alternative, which is to invoke the Claude Code binary through the dynamic linker with a shell function in `~/.bashrc`.